**`url_sources.user_input`**

`user_input` is one of three read-only attributes under `url_sources` in the `web_fetch` tool configuration returned by the `anthropic_beta_agents` data source of the Anthropic Terraform provider. It says whether URLs in the text of user messages may be fetched. The schema path is:

```
items.tools.agent_toolset_20260401.configs.web_fetch.url_sources.user_input
```

If the attribute was never set, it is null, which allows those URLs.